**Planning memo: two candidate evals, one token budget**

**Context.** We will hill-climb the prompt of our Claude-powered assistant, editing it and rerunning a fixed eval each round. We have two evals and budget for one. The selection rule is most signal per token, judged on three criteria: the mechanism we tune drives the score, run-to-run variance is low at small rep counts, and the mechanism is inspectable.

**Candidate A: overall answer rating.** It returns one number per case. Baseline scores differ widely between reps (repeated runs), so a gain would be indistinguishable from variance. We could raise the rep count or restrict to a calmer slice; chasing the noise is not an option. Even then, a win would be a black-box delta that we could not attribute and that might not generalize.

**Candidate B: lookups against a memory store that the prompt builds.** The score depends on the store, and reps agree closely. We can read what was written, see what was reused and follow the tool-call trace, so we can tell why a variant won.

**Open risk for B.** Building the store is stochastic, and agreement between reps on one store does not show how much separate builds differ. Before round 1 we will rebuild the baseline store two or three times with the prompt unchanged and score every build identically. The spread among those builds is the floor that any single prompt edit must clear.

**Recommendation.** Candidate B, once the rebuild spread is known.